**With customer-managed encryption keys, which MCP tunnel fields use our key and which use Anthropic's?**

For a Claude Enterprise MCP tunnel, the split looks like this:

| Data | Encrypted by |
| --- | --- |
| Tunnel names added while your key is active | Your key |
| Certificate authority (CA) certificates added while your key is active | Your key |
| Names of your tokens | Anthropic's key |
| Certificate fingerprints | Anthropic's key |
| Connector URLs | Anthropic's key |

Timing matters for the first two rows: your key covers the tunnel names and CA certificates that you add while it is active. A CA certificate and its fingerprint can therefore fall under different keys. MCP requests and responses are handled separately and follow the key coverage of the Claude product that sends them.